**The two parts of one batched request in C#**

"Where do I put the model name, and where does my ticket number go?" asks a developer at a concert ticketing startup. She wants Claude to categorize a backlog of fan emails in a single submission and is unsure how one item should be laid out.

With the Message Batches API in the Anthropic C# SDK, the items go in the `Requests` list of `BatchCreateParams`, the object passed to `client.Messages.Batches.Create`. Every entry has two members. `CustomID` is a label that she chooses, such as `"req-1"`. `Params` holds the message parameters: the model, the token limit and the messages.

```csharp
new()
{
    CustomID = "req-1",
    Params = new()
    {
        Model = "claude-opus-5-6",
        MaxTokens = 1024,
        Messages = [new UserMessageParam { Content = "Hello" }],
    },
},
```

Her ticket number can serve as the `CustomID`, while `Model`, `MaxTokens` and the email text belong inside `Params`.